**Tracing a 400 to an extra `thinking` field on Claude Sonnet 5.5**

When a Claude Sonnet 5.5 request without up-front thinking fails with a 400 error, inspect the `thinking` object for any field beyond `type`. `display` is one such field (`display_` in Ruby, `Display` in C# and Go), and a developer might add it to get note summaries. In this mode the summaries arrive in the progress-update `thinking` blocks without being requested, so remove the extra field. The mode with this restriction is `thinking: {"type": "between_tools"}`.